**API keys for Claude Platform on AWS in Claude Desktop on 3P**

An API key for connecting Claude Desktop on 3P to Claude Platform on AWS is generated in the AWS Console, under **Claude Platform on AWS > API keys**. A key created in the Claude Console does not work with this provider. The IAM principal behind the key needs this action:

```
aws-external-anthropic:CallWithBearerToken
```

It also needs the permissions that Claude Platform on AWS lists under its IAM policies. The key is long-lived and shared, so it suits trying the connection.